A developer studying how the Claude Security plugin for Claude Code tracks fixes wonders what every entry must contain, whatever the outcome, and how much of the scan report's text can steer the fix job.

In `patches.json`, the fix job's working record, each selected finding gets an entry called a unit. Three fields are always present. `id` is the finding's identifier and must match `^F[0-9]{1,9}$`, the letter F followed by one to nine digits. `title` is the finding's title, quoted. `status` takes one of three values: `patch_written`, `declined` or `skipped_stale`.

```json
{
  "id": "F3",
  "title": "Path traversal in attachment download",
  "status": "declined"
}
```

That excerpt omits the fields that depend on status. As for his second question, the `id` is the only report-derived value that is acted on.